**Classification prefills: the two replacements**

Classification prefills were partial assistant messages used to constrain Claude to a label format. They stop working in the last assistant turn on Claude 4.6 and later models and Claude Mythos Preview, where the Claude API returns a 400 error. One replacement is a tool whose enum field, a field limited to a listed set of values, contains the valid labels. The other is structured outputs, the feature that makes Claude's responses follow a given schema. Either is a recommended choice for classification tasks.